`BetaWebhookExternalStorageFailedEventData` (`external_storage.failed`) and `BetaWebhookExternalStorageRecoveredEventData` (`external_storage.recovered`) are Claude API beta webhook types about External Storage. The failed type reports that the storage's bucket failed Anthropic's check, and the recovered type reports that it passes the check again. Each object consists of `type`, `external_storage_id` (an `estrg_...` ID), `organization_id` and the deprecated `id`, and has no `workspace_id`.